**Worked example: an independent developer's four questions about Claude Code**

Priya is a freelance developer with a Claude Max plan. She operates her computer with a screen reader, which is software that reads on-screen text aloud. Before trying Claude Code, Anthropic's coding tool, she writes down four questions.

*Question 1: Does my plan work with it?* Yes. Claude Code can be used with a Max plan. The answer would be the same if Priya held a Pro plan or an Ultra plan, since those three are all usable with Claude Code.

*Question 2: Can I use it with my assistive software?* The Claude Code CLI can be used with a screen reader. CLI stands for command-line interface, meaning the form of Claude Code that takes typed input in a terminal. The Claude Help Center has an article titled "Use Claude Code CLI with a screen reader" for this case.

*Question 3: Is the model something I can configure?* Model configuration is supported in Claude Code, so Priya adds it to her list of settings to look at once she begins.

*Question 4: If I work with an API key, how is it managed?* An API key is a credential that identifies a caller to an API. In Claude Code, API keys can be managed through environment variables, which are named values that a shell or operating system passes to the programs that it starts.